A candle maker does her bookkeeping after midnight, when her children are asleep. She wants to ask her store's assistant a detailed question at that hour and get an answer fast enough that it feels like talking, without long pauses.

Shopify's Sidekick, the Claude-powered commerce assistant for Shopify merchants, is set up for that use. Anthropic's case study on Shopify explains that Google Cloud hosts multiple Anthropic models, and that this helps keep Sidekick available 24/7. The case study says the pairing of Claude's reasoning with Google Cloud's infrastructure delivers sophisticated multi-step analysis while holding the sub-second response times that natural conversation needs. For the candle maker, the multiple hosted models bear on whether Sidekick answers at 1 a.m., and the sub-second responses bear on whether a layered question still feels like a chat.